# The Creative Value Lens: three kinds of value in creative work

The first analytical tool that Claude Academy's course AI Fluency for Creative Work gives learners is the Creative Value Lens. A 10-minute video introduces it. The lens separates the value that a creative work produces into three named kinds: Creative Expression, Human Connection, and Distinctiveness. The first two are often shortened to Expression and Connection.

**Creative Expression** refers to the experience a work produces. A person examining a poem, a poster or a song for Expression asks what it is like to encounter that piece.

**Human Connection** refers to the relationship a work facilitates. Attention moves from the experience that the piece creates to the relationship that it makes possible.

**Distinctiveness** refers to whatever makes a work unlike any other work. The comparison is with everything else that has been made, and the question is what sets this one piece apart.

These three dimensions are not independent of one another. They push and pull on each other, so a creator who presses harder on one of them can lose something on another. A complete analysis therefore looks at each dimension and also at the way the dimensions interact.

AI enters the picture at this point. Introducing AI into creative work changes the dimensions. A writer or illustrator who starts using AI on a project can use the lens to look at Expression, Connection, and Distinctiveness again, because an earlier reading of the three may no longer describe the work. One stated goal of the lesson is that a learner can analyze any creative work through the lens and understand how its dimensions affect each other.